Getting Claude Code into a project's dev container can follow one of two routes. For a setup that already exists, adding just the Claude Code Dev Container Feature is enough to install Claude Code. To adopt the example configuration with its egress firewall, persistent volumes, and Zsh-based shell, take the `.devcontainer/` directory from `anthropics/claude-code` on GitHub and place a copy in your own repository. Its Dockerfile then needs adjusting for the toolchain your project uses.